Unparseable tool call recovery in Claude Code was improved in version 2.1.307. An unparseable tool call is one that Claude Code cannot parse. Since that release, Claude Code retries such a call up to twice, and it ends the turn with an error only after those retries have been used. The change appears among the improvements in the Claude Code changelog.